`inventory-operations` and `pricing-promotions` are merchant flows in anthropics/commerce-agents, and the commerce-builder plugin's `/add-commerce-flow` command gives each two behaviors to pin in starter evals. In `inventory-operations`, a restock is staged with a quantity, and a discarded change stays discarded. In `pricing-promotions`, a move past the cap is refused naming the cap, and a staging turn never calls `apply_change`, the merchant base tool that applies a change.